**Dispatch (Claude Code)**

Dispatch is a retired Claude Code feature. When it was available, you sent a task from your phone, and Dispatch started a Claude Code session for it in the Desktop app. Because it has been retired, mentions of Dispatch describe how the product used to work, and it should not be recommended as a current way to start sessions from a phone.